Between 30 and 60 references, sorted by category, are expected in Section 11 of a protocol produced by Anthropic's clinical-trial-protocol skill, and Section 10 is expected to contain every operational subsection. On the statistics side, the numbers written into the sample size discussion have to be the real ones from the calculation JSON file, and the calculation itself must either succeed or fall back with a disclaimer attached. These requirements come from the Step 4 quality checks of the skill in the anthropics/healthcare healthcare plugin.